**Q: The health check in the long-horizon coding agent demo failed with an AccessDenied on CloudWatch metrics. I take it the job was assuming its role as usual and the role was short a permission?**

A: No, the job wasn't assuming a role at all. LEARNINGS.md in the archived repository anthropics/riv2025-long-horizon-coding-agent-demo describes the `check-session-health` job in the GitHub Actions workflow `issue-poller.yml` failing with:

```
AccessDenied: User ... is not authorized to perform: cloudwatch:GetMetricStatistics
```

That job used direct IAM user credentials, with no `role-to-assume` setting. The IAM user held only `sts:AssumeRole` and `sts:TagSession`, so it had no permission of its own to read metrics. Every other workflow job already assumed a role through `role-to-assume`; the health check was the one job missing that step.